`vaultIDs` is an argument of `$client->beta->sessions->create` in the PHP SDK for Claude Managed Agents (beta). It takes an array of vault IDs, where a vault is a store of credentials for MCP (Model Context Protocol) servers. The agent itself declares each MCP server with a name and URL but no authentication. The session then attaches the vaults that contain credentials for those server URLs.

```php
$session = $client->beta->sessions->create(
    agent: $agent->id,
    environmentID: $environment->id,
    asyncTools: ['type' => 'enabled'],
    vaultIDs: [$vault->id],
);
```